**Q: I've got a marketplace ID from a colleague and honestly no idea whether it's our organization's or somebody's personal one. Can Terraform tell me whose it is?**

It can, through the read-only `owner` attribute of the Anthropic Terraform provider's `anthropic_beta_plugin_marketplace` data source. `owner` identifies the organization, or the member whose personal plugin marketplace it is, using two nested attributes.

`owner.organization` covers a marketplace that the organization owns, and no fields are listed under it. `owner.user` covers one member's personal marketplace, and its `user_id` string is that member's User ID.

```hcl
data "anthropic_beta_plugin_marketplace" "example" {
  marketplace_id = "marketplace_..."
}

output "marketplace_owner" {
  value = data.anthropic_beta_plugin_marketplace.example.owner
}
```